**Q: I'm new to the MCP Inspector and want to see its "Unknown Tool" and "Invalid Parameters" screens on purpose. How do I trigger them?**

Both are error panels for a `tools/call` rejected with JSON-RPC code `-32602`, and each has a simple trigger.

For "Unknown Tool", call any tool name that is absent from the server's `tools/list`.

For "Invalid Parameters", use a test server from the Inspector repository. After building the repo and its test servers, start this one from the repo root:

```bash
node test-servers/build/server-composable.js --config test-servers/configs/xmcpheader-modern-http.json
```

Connect to the URL it prints on stderr and call the `trigger_invalid_params` tool. The panels themselves render on both legacy and modern (2026-07-28) connections, and the Inspector picks between them by reading the error message.